**Cleaning up our GitHub Actions federation rule for the Claude API. Safe to delete the `repository_owner` line?**

Keep it. In a Workload Identity Federation (WIF) rule, `subject_prefix` is tested against the token's `sub` claim, a single string that encodes the repository and the trigger context. The `repository_owner` entry checks the owner through a separate claim, so it acts as defense in depth against edge cases in how `sub` is parsed. It belongs under `claims`:

```json
"match": {
  "subject_prefix": "repo:your-org/your-repo:ref:refs/heads/main",
  "audience": "https://api.anthropic.com",
  "claims": {
    "repository_owner": "your-org"
  }
}
```

It pins only the owner, so the repository and branch still need to be narrowed through `subject_prefix` or a `ref` claim.